Kwame launches a vulnerability scan from his Linux terminal, and it quits without producing a report. The sandbox requirements are met and his provider value is right, but Claude Code's auto mode isn't available to him.

The Claude Security plugin's `claude-security` command always works in auto mode, and it stops whenever that mode can't be used. The remedy depends on the reason. If the model Kwame has set in Claude Code lacks auto mode support, he reruns the command with the `--model` flag added, naming a model that does support it.

That flag solves only the model problem. When auto mode is unavailable for some other cause, Kwame leaves the shell command aside and runs the plugin's scan inside a Claude Code session.